**Q: I thought `name` was mandatory for reseller customers when creating a Claude API user profile. What if I don't have it?**

Leave it out. On `POST /v1/user_profiles`, `name` is optional for all profiles, including those with `access_type` set to `passthrough`, the value for a company your platform resells Claude access to. When you do send it, use the real-world name of the company or individual the profile represents, from 1 to 255 characters. On a `passthrough` profile, that is the name of the company you resell to, where you know it:

```json
{
  "access_type": "passthrough",
  "name": "Northwind Logistics Ltd"
}
```